**Customer discovery questions, answered from Anthropic's Founder's Playbook**

*What decides how much a founder learns from interviews?*
Anthropic's Founder's Playbook names two factors in its Idea stage chapter: the quality of the questions, and whether they are put to the right people.

*What should be ready before interviews begin?*
A testable hypothesis. The guide advises sharpening the problem statement with Claude until it says who exactly has the problem, how often, how severely, and what they do about it today. Without precise answers, the statement is not ready to validate.

*Is a big contact list useful?*
The playbook says a precise target profile is far more valuable. The profile specifies job titles, company types, team structures, and seniority levels. Founders then find where such people can be reached, including communities, events, LinkedIn groups, and Slack workspaces, and decide whom to contact first by closeness to the problem.

*Where can a founder hear how users describe the problem?*
Under trend analysis, the guide recommends tracking subreddits and LinkedIn groups for the exact wording users reach for. The same analysis includes asking Claude for analogous markets where a similar problem was solved, and for three regulatory, technological, or demographic trends over the next two years, each assessed as a tailwind or headwind.

*Which interview question is the rookie mistake?*
The generic question about the future, such as "would you use something like this?" The playbook prefers asking about the relevant past: "tell me about the last time you dealt with this problem."

*How does Claude help with the script?*
According to the guide, Claude can order questions so they reveal what people actually do rather than what they think they would do, flag drafts that are leading or too broad, and design follow-ups that probe deflections or vague answers.